Instructional designer Grace hears that a practice platform moved its live conversations to a faster model. She asks whether the simulated buyers got better, got worse, or changed in some other way.

For Yoodli, the AI roleplay platform built on Claude, the answer is the third. Yoodli had used Claude Sonnet for real-time conversation and then shifted that job to Claude Haiku 4.5. According to Anthropic's case study, which gives no version for Sonnet, the shift didn't change the quality of conversations, because Sonnet had already set that bar. The feel of the interaction is what changed. Faster responses keep learners in the flow of the conversation rather than waiting on the system, and that makes practice sessions feel more like real calls.